**Q: I committed a fix locally, ran `claude --cloud`, and the session behaved as if my commit didn't exist. Doesn't it just use my folder?**

Not when it clones from GitHub. The cloud VM for a Claude Code cloud session clones your current directory's GitHub remote at your current branch, so it sees what has been pushed. Push your local commits first, then start the session. The exception is when Claude Code uploads your local repository as a bundle instead of cloning, for example when the repository has no git remote.

Also note that `--cloud` works with a single repository at a time. After it starts, the task runs in the cloud while you continue working locally.